`option.WithStreamIdleTimeout(0)` removes the limit on how long a started stream may go without data in the Anthropic Go SDK. Left at its default, that limit fails the stream after 5 minutes of silence. The option can be passed to the client or to an individual request. A stream's total length isn't capped by the SDK's default 10-minute limits, so an overall bound on a streaming call comes from a context that has a timeout.

```go
client := anthropic.NewClient(
	option.WithStreamIdleTimeout(0),
)
```